# Questions about counts and rate limits in Claude Tag Federated agent access

**How many gateways can we register?**
The ceiling is 5 registered addresses per organization. That number covers gateways and authorization-server audience addresses combined, so an organization with two audience addresses has room for three gateways.

**Why did a request fail with HTTP 503 during a busy period?**
One possible cause is the limit on new identity tokens, the tokens Claude obtains to use a federated connection. An organization's agents may request 1,000 at once, then 200 per minute, summed over every connection (current behavior, may change). After that point, a request that needs a new token can fail with 503.

**What does the gateway connection check send?**
The console makes two `POST` requests to the address. Both have an empty body and include a test token. The check runs only against an HTTPS host with no path, and it doesn't follow redirects.

**The check seems slow. Should we start it again?**
Give it time first, since it can take up to a minute. Running it many times in quick succession makes the console refuse the check and show how long you need to wait.

**What happens if someone enters a gateway address we already registered?**
The console repeats the connection check unless the person skips it, then proceeds to the bundle step. The result already stored for that address is left unchanged.

**Is that repeat run free?**
No. It counts toward the limit on checks, so skip it when you only want to reach the bundle step.